**Error recovery guidance pattern (plugin-dev command-development skill)**

Error recovery guidance is a pattern in the documentation-patterns reference of the command-development skill in Anthropic's plugin-dev plugin. The Claude Code slash command runs a script with the !`...` bash execution syntax and then checks for a non-zero exit code. On failure, the message has four parts: WHAT HAPPENED, WHAT THIS MEANS, RECOVERY STEPS and NEED HELP?. The last part points to a troubleshooting guide and supplies an error code to quote to support.

```markdown
!`risky-operation.sh`

if [ $? -ne 0 ]; then
  ❌ OPERATION FAILED
```